**I'm new to the code-modernization plugin for Claude Code. How does its progress pane tell me whether a module it built has passed verification?**

Once `/code-modernization:modernize-verify` has run, the live progress pane gives every built module a verdict, shown as one chip in the module list and one mark on the module's tile on the map. The verdict is `PROVEN`, `PARTLY PROVEN` or `NOT PROVEN`, as `analysis/<system>/VERIFICATION.json` says. A module marked `NOT PROVEN` or `PARTLY PROVEN` also states its first reason in one line. An uplift, the plugin's same-stack way of working, is handled differently: it has one verdict for the whole upgrade.